**I got Claude Code working on Google Cloud's Agent Platform with the login wizard. Should I tell my whole team to do the same?**

For a team deployment, use the manual setup instead, and pin your model versions before you roll out.

Claude Code can be connected to Agent Platform (formerly Vertex AI) in two ways. The login wizard is the path for someone signing in with their own Google Cloud credentials, and it walks that person through the Claude Code side of the configuration. Manual setup configures Agent Platform through environment variables in place of the wizard, which suits CI or a scripted enterprise rollout. Your own sign-in fit the first case, while deploying across a team belongs to the second.